**Worked example: matching a broker's questions to Yardi Deal Manager tools**

Suppose a broker has added the Yardi Deal Manager plugin to Claude. The plugin accepts questions about deals, tenants, properties, vacancies and CRM (customer relationship management) records, and its Claude marketplace listing says that users "get clear answers instantly." The pairings below match sample questions to tools by tool name alone.

The broker starts with deals, the subject of six tools.

- "Which deals are active?" matches `dm_deals_get_active_deals`.
- "What is the ID of this deal?" matches `dm_deals_get_deal_id`.
- "What information do we have on it?" matches `dm_deals_get_deal_information`.
- "What are its economics?" matches `dm_deals_get_deal_economics`.
- "Which activities belong to it?" matches `dm_deals_get_deal_activities`.
- "Which stages has it passed through?" matches `dm_deals_get_deal_stage_history`.

Next come proposals, which have two tools. A request to see proposals lines up with `dm_proposals_get_proposals`, and a request to compare them lines up with `dm_proposals_get_proposal_comparison`.

Three further tools round out the session. A question about tenants points to `dm_tenant_get_tenants`, a question about tasks that are still pending points to `dm_pendingtask_get_pending_tasks`, and a request for an object's details points to `dm_object_get_object_detail`.

One condition applies to the whole conversation. The listing states that all interactions operate within the security and governance controls of the user's existing Yardi configuration, which in this example is the broker's configuration.